The credential key of a Claude Managed Agents vault credential is its `mcp_server_url` or its `secret_name`. When the credential is archived, its secret payload is purged, but this key remains visible on the record. Archiving also frees the key, so a replacement credential can be created with the same `mcp_server_url` or `secret_name`. Vaults, the per-user credential collections that sessions reference by ID, are a beta feature.